Deep into an acquisition, a corporate associate keeps finding new files dropped into the deal's shared document room and has to review whole folders against the same list of fields.

The `diligence-grid` template in Anthropic's anthropics/claude-for-legal repository is a Claude Managed Agent template for this work, matching the corporate-legal plugin. It watches a virtual data room (Box, Datasite, Intralinks or iManage) for new uploads and handles batch review. A steering event, the message that directs it, names a folder and a schema:

```
Review folder <path> against schema <schema-id>
```

It has four leaf workers, or subagents: doc-reader, extractor, normalizer and grid-writer. Grid-writer is the only one with the `Write` tool. The template needs adapting to the firm's systems first, and the associate's supervising lawyer still reviews, verifies and decides on what it extracts.